Bottom entry to a Claude cost search, meaning starting from the current setting rather than from a higher model tier, is defensible for steady-state tuning. The conditions are that the app already uses a current-generation model, its prompt is tuned, and the goal is only to trim. The procedure sweeps effort downward from the present level and always adds one more eval probe: the next model tier up, run at low effort.